**Extended context and interleaved thinking behind a gateway**

Extended context and interleaved thinking are two Claude Code capabilities requested purely through beta headers, with nothing added to the request body. If an LLM gateway strips the header, the upstream never learns that the capability was requested, so the feature becomes unavailable without any error message. The remedy is for the gateway to forward the `anthropic-beta` header verbatim.